**Q: Is there a dry run for SCIM syncs in Claude Enterprise? I'm nervous about clicking Sync blind.**

There is a preview, and it appears automatically in the sync flow. When you resync manually or save a mapping change in a Claude Enterprise organization, the admin console shows what the sync will do before anything applies. It lists how many members the sync will add, remove or modify, along with how recent the directory data is.

Review it before you confirm. If the numbers don't match what you expect, such as far more removals than people who actually left, cancel the sync. Then check your identity provider (IdP) directory and your group mappings before continuing.